**Q: I saw something called Amazon Ads Optimizer in the Claude marketplace. What is it, and what does it cover?**

Amazon Ads Optimizer – Automations.app is a plugin listed in the Claude marketplace on claude.com. According to its listing, it bundles 12 Amazon Ads skills. The areas named are Sponsored Products, Sponsored Brands, display, keyword and ASIN targeting, bids, budgets, ACoS, ROAS and reporting.

Each skill handles one kind of job. Among them, `amazon-ads-account-audit` reviews an account export for measurable opportunities, `amazon-ads-budget-pacing` diagnoses campaign pacing, and `amazon-ads-display-review` looks at display campaigns by goal, audience and attribution. The listing page has an "Add to Claude" link.